Retrying an identical command won't help when Claude Code refuses a `claude -p` or Agent SDK resume with `cannot resume into worktree` and you have suppressed transcript writes. The session's link to its git worktree (a separate working directory) would ordinarily be cleared, but that change can't be saved, and the error warns that the refusal will repeat. To carry on without the worktree, use one of the options the error names: start a new conversation, or pass `--fork-session`.